Halfway through an email asking Anthropic for early access, a craft brewery's part-time developer stops to check whether it is needed. He wants an agent that reconciles batch logs over long runs without building the loop or sandbox himself.

The email can be discarded. Claude Managed Agents is in beta, yet using it with cloud or self-hosted sandboxes requires no application. Three conditions apply instead:

1. Credentials for the Claude API, or for a cloud platform that offers Managed Agents.
2. A beta header on each request to a Managed Agents endpoint. The value is `managed-agents-2026-04-01`, and the SDK and the `ant` CLI set it automatically.
3. An organization that does not have HIPAA readiness enabled, for cloud or self-hosted sandboxes.

The third is a property of the organization he works in, so he confirms it before writing code.